Each time Farid's mail agent proposes a next step, it phrases the proposal differently: sometimes a bulleted list, sometimes a sentence. His server cannot turn that into buttons reliably.

The Actions Specification (v2) of the Claude Agent SDK email-agent demo gives the agent one format, taught through its system prompt. Actions, the one-click operations offered to the user, are emitted as a JSON object with an `actions` array:

```json
{
  "actions": [
    {
      "templateId": "send_payment_reminder_acme",
      "label": "Send payment reminder to ACME Corp for Invoice #2024-001",
      "params": {
        "invoiceNumber": "INV-2024-001",
        "amount": "$5,000",
        "dueDate": "December 15, 2024",
        "daysPastDue": 15
      },
      "style": "primary"
    }
  ]
}
```

In this example the entry names the template to use, the button text, the parameter values and the style. When the agent includes actions this way, the system renders them as clickable buttons.